**Three settings, three overhead sizes**

Roughly 6,600 input tokens go to a Messages API request before any page content is counted, about 880 more are added if all four optional members are enabled, and fewer are used if `configs` switches members off. Those tokens hold the tool use system prompt and the definitions of each member tool, meaning the individual browser actions such as `left_click` and `screenshot`. Together they are called the toolset definition overhead of `browser_toolset_20260801`, Claude's browser use tool.